**Self-test: thinking in a tool-using Claude application**

These questions concern thinking, Claude's reasoning before an answer, in the Claude Messages API. Answers follow each question.

**1. A request forces a tool call and also expects a thinking block. What happens?**
The two conflict. A forced tool call causes the request either to skip thinking or to return an error. A prefill has the same two possible outcomes.

**2. A Go service gets responses that end before any answer appears. Which field should the developer examine?**
`MaxTokens`. Thinking that runs long can spend the entire limit before the answer starts. The same limit is `max_tokens` in the API, `maxTokens` in PHP, `.maxTokens()` in Java, and `MaxTokens` in C#. The remedies are a higher limit or lower effort, where effort sets how readily and deeply Claude thinks. Resumable Messages, in beta, allow the same reasoning to continue in another request.

**3. Users of an agent should see what it is doing between tool calls, but not its reasoning. Which feature fits?**
Progress updates. Claude writes these short notes between tool calls, covering what it found and what comes next, and they work as a status line while the reasoning remains hidden.

**4. The application is about to return tool results. The previous response has a thinking block with no text. May the code drop it?**
No. Thinking blocks are required when tool results go back, and they must be sent unchanged, empty ones included.